Someone who wants a full week of classes, deadlines, gym time, shifts and plans with friends organized directly from a conversation with Claude can find a plugin for that job in the Claude marketplace. The plugin is called Goony, and its listing labels it a weekly planner. The scope stated there is the entire week, planned "right from your chat with Claude."